The 2026 State of AI Agents Report, as Anthropic described it in an article dated December 9, 2025, found a clear pattern in how enterprises use AI agents. Organizations were shifting from simple task automation to complex, multi-step workflows that span teams and business functions. The finding came from a survey of over 500 technical leaders that Anthropic conducted with the research firm Material.